**CLI command for an enrollment link on AWS?**

*Claude Platform on AWS. Want to try it from a terminal first, then wire it into our TypeScript backend. Other teams will port it later.*

From the CLI, the command is `ant beta:user-profiles create-enrollment-url`. It creates a Verification Portal enrollment link for a user profile. On Claude Platform on AWS this call is in the beta namespace in the CLI and the SDKs, and the spelling differs by language:

- TypeScript: `client.beta.userProfiles.createEnrollmentURL()`
- Go: `client.Beta.UserProfiles.NewEnrollmentURL()`
- C#: `client.Beta.UserProfiles.CreateEnrollmentUrl()`
- Java: `client.beta().userProfiles().createEnrollmentUrl()`
- PHP: `$client->beta->userProfiles->createEnrollmentURL()`
- Rust: `client.beta().user_profiles().create_enrollment_url()`

Watch the capitalization when porting: TypeScript, Go and PHP end in `URL`, while C# and Java end in `Url`.